**Terraform made the buckets. How does Anthropic know to use them?**

*I figured applying the EFS Terraform module finished the job. Is there another step for our Google Cloud platform project?*

Yes. With Enterprise Frontier Safeguards (EFS, in beta) on Claude models on Google Cloud, you name the buckets and keys through the data controls API. In the Python SDK, signed in with admin access:

```python
project_number = "123456789012"

client = anthropic.Anthropic()

controls = client.beta.organization.providers.google.projects.data_controls.update(
    project_number,
    cmek={
        "type": "enabled",
        "external_key_ids": {"us": "ekey_011CZkZFr7KpXc4nMgSvQh3w"},
    },
    storage={
        "type": "enabled",
        "buckets": {
            "us": {
                "project_number": "BUCKET_PROJECT_NUMBER",
                "bucket_name": "YOUR_BUCKET_US",
            },
        },
    },
)
```

`storage` maps each region to a bucket, and `cmek` (customer-managed encryption key) maps each region to a registered key ID. Drop `cmek` if you have no key.